**Why do I get `credential_auth_required` when I only added a host?**

*All I changed on my Claude Tag credential was `allowed_hosts`. The secret is already stored, so why is the update returning 400?*

Adding a host widens where the secret can be sent, and the Claude Tag API (beta, Claude Enterprise only) requires the secret for that kind of change. An update to a Bundle credential must include the secret in two cases:

- It lets the credential match requests that it didn't match before, such as by adding or replacing a host.
- It changes a setting inside `auth`, such as `scope` or `token_endpoint`.

Without the secret, either update returns `400` with the code `credential_auth_required`. Resend the update with an `auth` object that holds the credential's `type` and its secret, such as `private_key` for an `oauth2_jwt_bearer` credential.